A freelance medical writer has drafted six pages on safety checks, including step-by-step instructions and the day of every blood draw. The draft feels bloated, and he wants to know what he can cut.

Section 8.2 (Safety and Other Assessments) of the clinical trial protocol template in the anthropics/healthcare clinical-trial-protocol skill calls for a high-level discussion of all procedures. Detailed information can be provided further in a MOP or SOP, separate documents outside the protocol. The draw dates can go too, because the timing of procedures at each study visit is captured in Section 1.3, Schedule of Activities (SoA), and the time points need not be repeated.

Two things should stay. He notes where approaches to decrease variability are used, such as centralized laboratory assessments, and he indicates where appropriate that qualified personnel will perform the procedures and evaluations.